A weekly digest of papers in a researcher's field is one example Anthropic gives of academic work that can be set up a single time and then repeated. Reminders drafted from a grant calendar and summaries compiled from notes are its other two higher education examples. The user picks the schedule, and Claude runs the recurring task on it. The product that does this is Claude Cowork.